**The cards beside my chat in the Claude Desktop Code tab take up room. How do I get rid of them, and bring them back later?**

Those cards are the session details panel. Click **Hide session rail** in the session's title bar to remove it and **Show session rail** to restore it. You can also find those commands under **View options** in the title bar's **⋯** menu. Some title bars have an **Activity panel** button in their place; if yours does, click that. If the panel vanishes when a mod's backdrop shows, **Show session rail** or **Activity panel** returns it. Should it still be missing, check which Code tab layout you have.